Five minutes after Claude starts it is the default timeout, and until then Claude goes on responding to what gets reported, even though its turn in a `claude -p` run (Claude Code's non-interactive mode) has finished. The wait is over at that timeout or at the cap on background work, 10 minutes after Claude's most recent turn by default, depending on which arrives sooner. The background work that follows this rule is a Monitor watch.